A token can have a valid Anthropic signature, the right issuer, a matching audience, and time left before expiry, and still belong to another organization. This happens because one issuer serves every Claude Tag organization, and for AWS the audience is also common to all of them. Gateways, AWS roles, Google Cloud identities, and authorization servers connected through Federated agent access must therefore all perform a subject check, since the subject is what names the organization.